Mistakes that shortchange a person or double-pay a period are gathered in `reference/gotchas.md`. For each anomaly check with its threshold and wording, the file is `reference/anomaly_rules.md`. Journal entry structure and job-cost allocation sit in `reference/books_sync.md`, while the layout and totals block are in `reference/run_sheet_format.md`. Pulling from Gusto, uploading a spreadsheet, and setting up the roster and period are handled in `reference/timesheet_intake.md`. Together these are the five reference files of the payroll-prep skill in Anthropic's small-business plugin.